Five things are established before anything else when Claude helps co-author a document through this workflow: the kind of document being written, its primary audience, the impact it should have on someone who reads it, any template or format it must follow, and whatever other constraints or context apply. Formal answers are not required, since shorthand or a loose dump of information is accepted. These opening questions start the Context Gathering stage of the doc-coauthoring skill in Anthropic's anthropics/skills repository.